Fatima's coding helper asks Claude to work harder on tricky turns and ease off on simple ones, so her code picks a different effort setting for each request in a conversation. Her cache reads vanish whenever the setting flips.

On the Claude API, the effort level is rendered into the prompt. Changing the top-level `output_config.effort` between requests therefore invalidates the prompt cache, the stored copy of the already-processed prefix that later calls would otherwise reuse cheaply.

She has two options. The first is to hold `output_config.effort` constant for the whole conversation. The second is a per-message effort change, which keeps the cache. That option is in beta and works only on models that support it, so Fatima needs to confirm her model does before relying on it.